Claude for Excel sends conversations to Anthropic when the user signs in with a Claude account and connects directly to Anthropic. What is sent includes the content Claude reads from the workbook and any files the user attaches. Clearing chat history in the add-in removes only the copy in the browser, so it does not delete the messages or attached files that Anthropic keeps.